**Worked example: counting the Zoom AI Services API, path by path**

According to the AI Services reference in the Zoom plugin, a partner-built Claude plugin in Anthropic's knowledge-work-plugins repository, Zoom's current AI Services OpenAPI surface is Scribe-focused, with 6 endpoint operations, 4 path templates, and 1 tag, Scribe. A path template is a URL path that may contain a placeholder such as `{jobId}`. Going through the templates shows how four of them yield six operations.

**Template 1: `/aiservices/scribe/jobs`.** It carries two batch operations, a GET and a POST. The running total is 2.

**Template 2: `/aiservices/scribe/jobs/{jobId}`.** This template addresses a single batch job and also carries two operations. GET is `getBatchJobStatus`, summarized as "Get Batch Job Status". DELETE is `cancelBatchJob`, summarized as "Cancel Batch Job". The running total is 4.

**Template 3: `/aiservices/scribe/jobs/{jobId}/files`.** A single GET operation lives here, `listBatchJobFiles`, which lists the files of a batch Scribe job. The running total is 5.

**Template 4: `/aiservices/scribe/transcribe`.** One POST operation brings the total to 6.

Three operations take a `{jobId}`:

```
GET    /aiservices/scribe/jobs/{jobId}        getBatchJobStatus
DELETE /aiservices/scribe/jobs/{jobId}        cancelBatchJob
GET    /aiservices/scribe/jobs/{jobId}/files  listBatchJobFiles
```

A developer who wants to know how a job stands uses the first line, one who wants to cancel it uses the second, and one who wants a list of its files uses the third.